**Far fewer requests than the task normally takes**

An eval attempt ends as completed with score 0, having used much less wall-clock time and far fewer requests than that task's usual minimum. This profile is an example of an anomalous zero. When hill-climbing a Claude-powered app, such zeros are removed only under a rule that was fixed before the scores came in, and the unfiltered figure is reported next to the filtered one. That pre-registered rule is the scrub predicate.